**What `cited_text` costs in Claude API citations**

`cited_text` holds the passage that a Claude citation points to, and it is supplied for convenience. Internally, the model writes citations in a standardized format, which is then parsed into the cited text and the document location indices. This makes the citations feature very efficient with output tokens, as `cited_text` is not counted among them. The field is also excluded from input tokens when an earlier response is passed back in a later conversation turn.